A ninth path prefix, a 101st host or a seventeenth header makes the Claude Tag API (beta, Claude Enterprise organizations only) refuse a Bundle credential with `400` and no error code. An empty host list, an empty header list or a 129-byte prefix fails the same way. The bounds behind these failures are 8 entries of up to 128 bytes in `path_prefixes`, 1–100 entries in `allowed_hosts`, and 1–16 entries in the `headers` of a `bearer` credential.